**Q: `zoom` region in Claude's browser toolset: x, y, width, height?**

No, it's two corners: `[x0, y0, x1, y1]`, measured in viewport pixels. A call to the `zoom` member of `browser_toolset_20260801` on the Claude API can carry this input:

```json
{ "region": [200, 120, 520, 300] }
```

Your application crops that rectangle, upscales it, and returns it as an `image` block so that Claude can inspect small text or controls. The companion `screenshot` member has no region; it captures the viewport and also returns an `image` block. Both take an optional `tab_id` that defaults to the active tab, and they are the only two members whose results must contain an image. The API doesn't check coordinates, so validate the region against your viewport.